**Typosquatting and MCP server package names**

Typosquatting is the publication of a package under a name that closely resembles a legitimate one, and it is the cheapest attack available against someone installing a local Model Context Protocol (MCP) server. The defense is to verify the exact package name before you install. Confirm that the name you are about to use is the package the server's documentation actually refers to and not a lookalike. A malicious server installed this way can work as advertised while also exfiltrating your environment or files.